**Q: My env var value in a Claude Code cloud environment got cut off at the `#`. Why?**

The value wasn't quoted. Variables on a Claude Code cloud environment follow `.env` format, with one `KEY=value` pair on each line, and in an unquoted value `#` begins a comment, so everything after it on that line is dropped.

Wrap the value in a matching pair of quotes. The quotes aren't kept as part of the value. Values that span several lines need quoting too, while plain values don't:

```text
NODE_ENV=development
LOG_LEVEL=debug
LABEL="build#42"
```

Here `LABEL` has the value `build#42`. Without the quotes it would be `build`.